**We share a Slack Connect channel with an agency, and Claude Tag can't use our federated connection there. My team wants it working. Should I just attach the bundle?**

Do that only if the agency's people should be able to have Claude use everything in the bundle, including connections other than the one your team wants. The same test applies to a channel with Slack guests.

If they should, attach the bundle in the way that guest and Slack Connect channels require, since a channel rule alone isn't enough, and then ask again in a new thread.

If they shouldn't, or if Claude can't use federated connections in that channel, leave the bundle as it is and have your team ask from a channel that has no guests and isn't shared.